A pub-trivia company's developer keeps a notes file of open decisions for connecting Claude to its question-bank MCP server on Kubernetes: whether to reuse the connection a colleague made in the browser, and how to replace its token later.

Both are settled in one block of `values.yaml`. This applies to the Anthropic Helm chart for MCP tunnels on Claude Platform (research preview, access by request) when installed with programmatic access:

```yaml
tunnel:
  id: ""
  tokenVersion: "1"
```

An empty `id` tells the chart's setup hook to create a tunnel during install. A `tnl_...` value attaches the chart to an existing tunnel from the Claude Console, so he pastes in his colleague's ID.

`tokenVersion` controls rotation of the tunnel token. When he increments it, from `"1"` to `"2"` for example, the token rotates on the next upgrade.